Export and import between computers is something a Claude for Government organization may not allow for Claude Desktop. In that case you can't move your data with a zip file, and you ask your IT administrator to copy it for you. Make the request before you use Claude on the new computer, because the administrator's copy replaces any Claude Desktop data already there.